Priya is building a Windows app for group guitar lessons on the Zoom Video SDK. She has one video panel, but she wants the teacher and two students on screen together.

The video-sdk/windows skill in the partner-built Zoom plugin for Claude (repository anthropics/knowledge-work-plugins) says that multiple participants need one HWND, a Windows window handle, per user. Priya should create a separate window or panel for each person, then subscribe each user's video canvas to that user's own window:

```cpp
// Create separate windows/panels for each user
HWND selfVideoWindow = CreateWindow(...);   // Your video
HWND user1Window = CreateWindow(...);       // User 1's video
HWND user2Window = CreateWindow(...);       // User 2's video

// Subscribe each user to their own window
myself->GetVideoCanvas()->subscribeWithView(selfVideoWindow, ...);
user1->GetVideoCanvas()->subscribeWithView(user1Window, ...);
user2->GetVideoCanvas()->subscribeWithView(user2Window, ...);
```

Here `myself` is the local user, and `user1` and `user2` are the other participants. A lesson with three people therefore uses three windows and three `subscribeWithView` calls.